**My dev server blocks Claude Code. Can Claude keep going while it runs?**

*Whenever Claude Code starts my dev server through Bash, the command never exits and I'm stuck waiting. Is there a way to push it aside so Claude keeps working?*

Yes. Claude Code 1.0.71, released August 7, 2025, added background commands. Pressing Ctrl-b ran any Bash command in the background, and Claude could carry on with other work while that command continued. The feature was aimed at your situation: long-lived processes such as dev servers and commands that tail logs. It was not restricted to those two cases, since it applied to any Bash command. Run `claude --version` to check that your installed version is 1.0.71 or later.